Some decks draw on several documents at once: the figures might sit in a data export while the background comes from a research report and the conclusions from an internal analysis. For a presentation assembled from many sources like these, it helps to give Claude the documents and let it bring what matters into formatted slides. That is the purpose of uploading files, through the plus button, in the Claude for PowerPoint add-in.